Because AWS Bedrock AgentCore runs on Graviton, the agent container in Anthropic's re:Invent 2025 demo has to be ARM64. Its code needs at least Python 3.10, owing to a `match` statement in `src/security.py`. On the JavaScript side, `frontend-scaffold-template` keeps to features compatible with Node 18+. The container's setup, which pins Python 3.12 as the base image, detects architecture for the AWS CLI v2 download and takes an old Node.js version from the Debian repos via apt, is defined in the riv2025-long-horizon-coding-agent-demo Dockerfile.